Priya builds a dashboard for a market research firm whose Claude agents run on Amazon Bedrock. Her logs hold two identifiers for a line of work that seemed to stall overnight, and she wants to look at that single line of work on its own.

The call she needs is Get Session Thread (Amazon Bedrock), part of the Claude API's beta Managed Agents interface. A thread is an execution thread within a session, and this endpoint retrieves one of them. The method is `GET`, and the path names the session first and the thread second:

```
GET /anthropic/v1/sessions/{session_id}/threads/{thread_id}
```

Priya substitutes the two identifiers from her logs into the path. A successful request returns status 200 with that thread as a `BetaManagedAgentsBedrockSessionThread` object, and Anthropic's example response includes fields such as `status`, `stats` and `usage`.